The Yelp plugin for Claude includes a way to request a quote from a service professional. Its marketplace listing describes two parts to the request: the user chooses a service and answers project questions. This option applies to service professionals, whom the listing calls "service pros", one of the kinds of local business that the plugin helps users discover and connect with.